Failed jobs at a shipping-label address checker go to a holding queue, and an operator replays them by hand. One job renewed a customer's Claude credentials successfully and then crashed on a later step. Its payload still holds the old renewal token, and replaying it five minutes later cuts that customer off entirely.

Refresh tokens in Claude Platform OAuth, a beta feature whose behavior can change, work once. On a `billing:attribution` connection, every refresh returns a new `refresh_token` that replaces the one sent. If a replaced token is sent again more than 30 seconds later, the connection's tokens are revoked, and that includes the current access token.

The fix is to keep refresh tokens out of job payloads. The job saves the new `refresh_token` as soon as the response arrives, and any replay reads the latest stored value.